**Q: What does the ai-governance-legal setup interview want to know about my team's structure?**

Part 4 of the `cold-start-interview` skill, in the ai-governance-legal plugin of Anthropic's claude-for-legal repository, is titled "Governance and escalation" and is allotted about 2 minutes. Its team questions have Claude ask how many people work on AI governance and whether the company has a dedicated AI ethics or responsible AI function, or whether the work sits in legal, privacy or security. Claude also asks who owns the relationship with AI vendors (legal, procurement or IT) and whether a CISO, CPO or equivalent owns AI risk.